A freelance marketing consultant does much of her client planning in conversation with Claude. Every time a plan needs to become slides, she leaves the chat, opens a separate design tool and rebuilds the ideas by hand. She wants to know whether the slides can be made where the thinking already happens.

The Claude marketplace lists a connector for this called Beautiful.ai MCP, under the tagline "Build and edit presentations". It is the Beautiful.ai connector for the Beautiful.ai plugin. Its listing says that it builds and edits presentations with the user, in the chat, so both the first draft and the later changes can stay in one conversation. To start, she opens the Beautiful.ai MCP page in the marketplace and selects "Add to Claude".